Claude Mythos Preview, together with Claude Opus 4.6 and Claude Sonnet 4.6, accepts two thinking types on Claude Platform: adaptive thinking and extended thinking (type `"enabled"`, with a fixed `budget_tokens` budget). For Opus 4.6 and Sonnet 4.6, the extended thinking support is marked deprecated. A model that has no extended thinking support responds to `"enabled"` with a 400 error.